**Q: How much does prompt caching actually save?**

The Claude Cookbook tutorial on prompt caching, published August 14, 2024, stated that fully leveraging prompt caching in the Claude API can cut latency by more than 2x and reduce costs by up to 90%. Prompt caching means storing context from a prompt and reusing it across calls. Note the wording on both numbers: they describe full use of caching within the prompt, and 90% is an upper bound. The tutorial pointed to repetitive tasks over detailed content, such as working with the text of a book again and again, as the place where the savings become significant. Expect no speed benefit on the first call, which only creates the cache.